# Starting in the Hardest Domain: The Kepler Case

Kepler, a startup founded in 2025, combines Claude as a reasoning layer with deterministic infrastructure that serves as a trust and verification layer. Its product for financial analysts is Kepler Finance, but according to Anthropic's April 30, 2026 profile of the company, the underlying platform is domain-agnostic by design: it is not tied to a single industry.

Finance was chosen as the starting point on purpose. Four features make it one of the most demanding environments for AI. Financial data is dense. Financial terminology is overloaded, so that a single term may have two different meanings. The calculations are complex. And the field has zero tolerance for error.

An architecture built to survive that scrutiny, the profile states, applies wherever professionals need verifiable answers from large document collections. Anthropic's article gives two illustrations. In healthcare, providers reconcile clinical trial data against treatment protocols. In law, teams trace precedent across decades of case law. The division of labor stays the same in each setting, with Claude reasoning about the question and the infrastructure guaranteeing the answer. These fields appear as places where the architecture applies; the product Kepler had released at that date was for finance.

Kepler's CEO and co-founder, Vinoo Ganesh, indicated that more products would follow: "Kepler Finance is our first product. It won't be the last."